`worker_token_key` is the entry in the `store_config` table of a self-hosted Claude Managed Agents database that holds the key for signing workers' tokens. After a restore, delete it if you replaced the key since the backup, and the server creates a new one when it starts. On Kubernetes, connect to `<database>` as `<role>` (from your connection string) and run:

```sql
DELETE FROM store_config WHERE key = 'worker_token_key';
```

On Docker Compose, pipe the same statement into `psql` in the `postgres` container from the old release's Compose directory.